A QA analyst has changed an agent and wants to retest only the cases she cares about, without waiting several minutes each time.

The eval command in the StockPilot workshop (anthropics/cwc-workshops) accepts a `--task` option for this.

```bash
uv run evals --agent starter --task F3
uv run evals --agent starter --task F1,F2,F3
uv run evals --agent starter
uv run evals --compare starter
```

The first line runs a single task, F3. The second runs a subset given as a comma-separated list. The third, with no `--task`, runs the full suite of 12 tasks and takes about 5-8 minutes. The fourth compares the before agent, which is the original read-only reference, with the starter agent she is editing. If she edited `agents/starter/agent.py`, she must run `uv run deploy starter` before any re-run.